**Dependency inventory needs three fields for Claude Fable 5: status, release date, end-of-life date. Values?**

| Field | Claude Fable 5 |
| :---- | :---- |
| Status | Active (legacy) |
| Released | June 9, 2026 |
| Retirement | Not sooner than June 9, 2027 |

Copy the third value with its wording intact. "Not sooner than" makes June 9, 2027 the earliest possible retirement date, one year after release, and not a scheduled shutdown day. If your inventory only accepts a date, label it "earliest retirement." The status "Active (legacy)" means that Claude Fable 5 is still available while a newer model, Claude Fable 5.2, is the current Fable model.